Outdoorithm Collective is a nonprofit connecting urban families with nature experiences, co-founded in 2024 by Justin Steele, who later co-founded Kindora. Steele found himself with $30,000 in the bank and hundreds of families waiting to go on trips. The funder prospecting tools he looked at were either prohibitively expensive or unhelpful. He paid $4,000 for one platform, and it returned 3,000 matches with no meaningful filtering. "Structuring unstructured information is AI's superpower," Steele said.